**Q: I've just started with Anthropic's bio-research plugin. Does it offer any help with presenting why my project matters, or does it stop at picking one?**

It covers presentation too. In Anthropic's knowledge-work-plugins repository, the bio-research plugin's scientific-problem-selection skill includes "Skill 3: Optimization Function Selection", which helps a scientist articulate how a project should be evaluated and what success means. The main evaluation frameworks are basic science, technology and invention or application. Phase 9 of that skill, Communication Strategy, applies once a framework has been selected and explains how to lead with it in four settings: talks, papers, grants, and conversations with a PI or committee. Each setting gets its own guidance, such as opening lines for a talk and vocabulary for an abstract.